Three details confirm that Anthropic accepted a pod's Microsoft Entra token: status `200`, an `access_token` whose prefix is `sk-ant-oat01-`, and an `expires_in` figure counted in seconds. Seeing them means Workload Identity Federation is issuing Claude API credentials to that workload on Azure Kubernetes Service (AKS). The test that produces them has to run inside a labeled pod, where executing the token-exchange sample verifies the Entra Workload Identity configuration.